**Chat and terminal work share the same limits**

A Pro, Max, or Ultra subscriber who codes in the terminal with Claude Code and also holds conversations with Claude isn't drawing on two independent allowances, because usage from both interfaces is combined when it is counted toward the limits. When an included limit is exhausted, the feature that allows pay-as-you-go continuation in either interface is usage credits, provided they are enabled on the account.